**Keeping the prompt cache alive during a long command in Claude Code**

The prompt cache can expire while a long shell command is in progress. To prevent that, Claude Code 2.1.318 applies a 3-minute threshold on every provider, after which the command is sent to the background. This rule, listed among the release's changes, applies to shell commands run by background subagents.